A developer building a screenplay feedback site uploads drafts for Claude to critique and gives each one a one-day lifetime. While writing the help page, he is about to add the line "drafts are guaranteed to be erased after 24 hours", based only on that setting.

The setting doesn't support the sentence. In the Claude Files API, `expires_in_seconds` sets when an uploaded file expires, between 3,600 and 7,776,000 seconds after upload. Once a file has expired, a Messages API request that references it fails. Expiry is not a guaranteed-deletion control, however, so it can't be treated as a promise that the data is gone at that moment.

He can keep using expiry to limit how long a draft is usable in messages. Before relying on it for data handling, he should read "File expiration" at `https://platform.claude.com/docs/en/build-with-claude/files.md`.